**EPS alone doesn't tell me whether a quarter was good. Does the S&P Global earnings preview skill cover anything else?**

Page 2 of the `earnings-preview-single` report has a bulleted list titled "Key Metrics Beyond Headline EPS". It holds 3-5 items, the specific metrics that will determine whether the quarter is good or bad beyond the earnings-per-share number. Each item states three things: what the metric is, what consensus or management expects, and why it matters. The skill asks Claude to be specific, and its example is "Walmart Connect ad revenue growth (consensus ~30% y/y, 3Q was 33%)".